**If I delete my list of permitted domains from an `anthropic_beta_environment` config, the list gets cleared, yes?**

It does not. In the `anthropic_beta_environment` resource of the Anthropic Terraform provider, the attribute in question is `config.cloud.networking.limited.allowed_hosts`, an optional list of strings that specifies the domains the container can reach. If you remove it from the configuration, the list keeps its current value. Suppose you applied this:

```terraform
networking = {
  limited = {
    allowed_hosts = ["api.example.com"]
  }
}
```

After you delete the `allowed_hosts` line and apply again, `api.example.com` is still on the list. The two other settings under `limited`, `allow_mcp_servers` and `allow_package_managers`, also keep their current values when removed.